A sales operations analyst named Tomás opened a conversation by asking Claude to check his reasoning step by step, then build a lesson, a workbook from his lead-scoring export, and a map of related ideas. Twenty messages later he is still answering probability questions, and he wonders whether his opening requests have been forgotten. He considers pasting the original prompt again.

He can skip that. Claude Opus 5.5 follows instructions precisely across the whole sequence: the diagnostic conversation that finds the misconception, the construction of the three artifacts (an interactive lesson, a workbook applied to his own data, and a concept map linking to related topics), and any follow-ups afterward. What Tomás specified at the start carries through. When he later asks for a learning sequence on the next concepts on the map, his initial requirements still apply.